# Troubleshooting: an app breaks after upgrading the Anthropic C# SDK past 13.10.0

**Symptom: `AnthropicException` appears while the client is being built.**

Version 13.11.0 (2026-11-19) added a compatibility check that runs when you build a client. It throws if your app includes a library compiled against a different major version of the `Anthropic` package. The check exists because a mismatched library can misbehave without raising any error. Find that library, then upgrade it or rebuild it.

When neither fix is possible yet, you can disable the check. The call must run before you build a client:

```csharp
AppContext.SetSwitch("Anthropic.CheckAssemblyVersionCompatibility", false);
// Build the client after this line.
```

The switch removes the exception and leaves the mismatch in place, so the library can still misbehave silently.

**Symptom: a custom HTTP handler no longer finds `StringContent`.**

A custom HTTP handler is your own code that sees requests on their way out. Version 13.10.0 (2026-11-17) began handing such handlers the request body as `ByteArrayContent`, a change made to allocate less memory for each JSON request. The bytes and headers did not change as part of that swap, so only code that depends on the content type needs updating.

**Symptom: logged bodies or raw JSON look different.**

To use less memory on large image and PDF requests, 13.10.0 also stopped writing `+`, `<`, `>`, `&`, `'`, backticks and most non-ASCII text as `\uXXXX` escapes. The meaning of the JSON is unchanged, but handlers receive non-ASCII UTF-8 bytes. `GetRawText()`, the raw JSON text that models and unions keep, changed in the same way, while `ToString()` did not. Bodies that the SDK rewrites, such as requests through `AnthropicVertexClient` or `AnthropicBedrockClient`, stayed escaped in that release.